The ask-first list in Claude Academy's example nonprofit AI use policy names work that staff bring to the policy owner before starting it in Claude. Alongside client-identifying information, it has four entries. The first is bulk donor exports, wealth screening or major-gift research on named individuals. The second is HR and personnel matters: hiring screens, performance write-ups and investigations. The third is connecting Claude to a new system of record (CRM, case management, finance) through a connector. The fourth is preparing filings or formal responses to a regulator, auditor or attorney.